**My `chart reference digest mismatch` error shows a digest different from the one I pinned. Which one do I trust for our Claude Enterprise MCP tunnel Helm chart?**

Don't trust the registry's digest in the error, because it can belong to a replaced chart. Check your own command instead: compare its chart version and digest with your records or with the MCP tunnel releases page.

If both values are correct and Helm still stops, contact your Anthropic account team. An urgent change doesn't have to wait for their answer. Remove `:<chart-version>` from the chart address in the meantime, and keep the digest that you verified.